# Auto-allow and its exceptions in Claude Code's Bash sandbox

Bash sandboxing is the Claude Code feature in which the operating system restricts where Claude's shell commands can write files and which network hosts they can reach. Sandboxing can be paired with auto-allow, under which Claude Code approves most sandboxed Bash commands without showing a prompt. Auto-allow still has exceptions, and Claude Code can ask about or block certain commands that run inside the sandbox.

Permission rules account for one group of exceptions. These rules live in settings files, and a sandboxed command that matches a Bash deny rule or an ask rule can still be blocked or brought to you for a decision. A developer who has the ask rule `Bash(git push *)` can therefore be prompted when Claude tries to push, even with auto-allow on.

Rules about file paths form a second group. Some commands that name a path covered by a `Read` or `Edit` deny rule can be prompted or blocked, and putting that path in the `allowRead` list does not exempt them. This check requires Claude Code v2.1.345 or later.

Deletion is a third case. When the top-level command is `rm` or `rmdir` and its target is a path that Claude Code recognizes as critical, Claude Code can stop to ask or can block the command.

These cases are examples and do not exhaust the exceptions. PowerShell commands, some Monitor commands, commands in plan mode or auto mode, and commands that begin by setting a variable can be asked about or blocked as well.